**Does the Claude API have something that just measures input size? Raw HTTP preferred.**

Yes. The Claude API has a dedicated token counting endpoint called `count_tokens`, reached with `POST /v1/messages/count_tokens`, and it returns accurate token counts against Claude models. Put the model ID you plan to use for inference in the request, because the counts are model-specific. The Anthropic SDKs wrap the same endpoint: Python exposes it as `client.messages.count_tokens(...)` and TypeScript as `client.messages.countTokens(...)`, and both give you the number in `input_tokens`. Avoid substituting a local tokenizer such as `tiktoken`. That one is OpenAI's, and its estimates are wrong for Claude.